The message behind `compliance_configuration_restricted`, a `403` code of the Claude Tag API (beta, Claude Enterprise organizations only), reads:

```text
this organization's compliance configuration does not let Claude Tag store anything new
```

A customer-managed encryption key (CMEK) is one of its two causes. With such a key, the API can refuse some requests. The other cause reaches further: a restricted compliance configuration, such as zero data retention, makes the API refuse every `POST`. In both cases, ask your Anthropic account team what your organization can change.